Every write by the merchant agent in anthropics/commerce-agents is staged until a person approves it, and the example demos offer two ways to take that approval. By default, only the button on the preview card applies a change. The alternative accepts an approval typed in chat. One environment variable picks between them, with `1` (the default) for the button and `0` for chat, and it is called `MERCHANT_REQUIRE_HOST_APPROVAL`.

```bash
MERCHANT_REQUIRE_HOST_APPROVAL=1
```